**Handing the device over after declining access**

An indie game developer, Oluwaseun, cancelled the permission screen when he attached a simulated iPhone, because he wanted to play a level himself. He has now reached a menu with a misaligned button and would like Claude to check it.

Claude Code Desktop offers a control for this in the iOS Simulator pane: clicking **Let Claude use it** gives Claude access to the attached device. With access, Claude can receive screenshots and app debugging data, such as the text of on-screen elements. Screenshots go to Anthropic, so the device shouldn't be signed in to real accounts.

The pane, in public beta on macOS, is included in Pro, Max, Ultra, Team, and Enterprise plans. Enterprise organizations with a HIPAA configuration enabled and third-party provider users are excluded.